The **Claims** tab of an Okta authorization server is where a custom claim is added to the access token. For Workload Identity Federation with the Claude API, this step is optional and serves to match a token on something other than the service app's Client ID. Once the claim is defined in Okta, the Anthropic federation rule can match it with the `claims` map or with a `condition` written in Common Expression Language (CEL).